**Reading supplier reports without a conversion step**

Marta runs purchasing for a furniture maker, and her team's developer, Owen, has been asked to build a tool that answers questions about supplier reports. The reports arrive as PDF files. Owen's first plan is a separate stage that turns each file into plain text before anything reaches the model.

That stage can be dropped. Through the Claude API, Claude reads and analyzes PDF files directly, which suits it to document processing jobs like this one. Owen base64-encodes the file and places it in a user message as a content block whose type is `"document"` and whose media type is `"application/pdf"`. A text block in the same message carries Marta's question.

```python
[
    {
        "type": "document",
        "source": {
            "type": "base64",
            "media_type": "application/pdf",
            "data": file_bytes,  # base64 string of the PDF
        },
    },
    {"type": "text", "text": "Which delivery dates changed this quarter?"},
]
```